The `_meta` field carries OpenTelemetry trace context from some MCP client libraries to the MCP server. During an MCP tool call, the Anthropic SDK's tool span is the current span, so a server that reads `_meta` can add its own spans beneath it. Both halves are required: the client library must send the context, and the server must read it. Python's `mcp` package sends it from version 2.0, and so does C#'s `ModelContextProtocol` package. The MCP SDKs for TypeScript, Go, Java, Ruby, and PHP don't on their own.